**Q: Three calls are open in my Claude Managed Agents session (async tools on), and the third finished first. Must I hold its result until the first two are done? I also expect a fourth call, so maybe I should wait for that too?**

Hold nothing. A session created with async tools takes answers in whatever order they're ready, so send the third result now, and the others as they finish. The session doesn't need to be idle either: answering while it is `running` is allowed. Waiting for the fourth call is the risky part. The server may keep a call back until you have answered other calls, so the one you're expecting might depend on the very answers you're sitting on. Respond to each call on its own, as its event arrives.